**Quiz retakes in Claude Academy**

Quiz retakes in Claude Academy have no retry limit, and a learner can normally try again immediately after a failed attempt. One exception applies. Academy sets a daily limit on completion badges, the awards earned by passing a course's quizzes. For a learner who has reached that limit, the quiz opens again at midnight US Pacific time.